`inline_agents` and `predefined_agents`, under `items.multiagent.multiagent_20261001.subagents.enabled` in the Anthropic Terraform provider's `anthropic_beta_agents` data source, have different shapes. `inline_agents`, which concerns agents that are not saved, has `disabled` and `enabled` nested attributes, and neither lists attributes of its own. Each entry of `predefined_agents`, the list of saved agents, has an `id` and a `version`:

```text
items.multiagent.multiagent_20261001.subagents.enabled
  inline_agents (Attributes)
    disabled (Attributes)
    enabled (Attributes)
  predefined_agents (Attributes List)
    id (String)
    version (Number)
```